**Zoom's OpenAPI specifications, as the Zoom plugin describes them**

The Zoom plugin is a partner-built Claude plugin for planning, building and debugging Zoom integrations, kept in the GitHub repository anthropics/knowledge-work-plugins. Its rest-api skill includes a reference page on OpenAPI and Swagger specifications. An endpoint is one callable operation of an API, and a specification file describes endpoints so that tools can read them. The plugin's reference explains that Zoom publishes such files for two purposes, generating API clients and integrating with tooling, and it marks both official files as deprecated.

The first file describes Zoom API v2, which the reference heads as the current version even though the specification itself is deprecated. It is written in Swagger 2.0 as JSON, is named `openapi.v2.json`, and lives in the github.com/zoom/api repository. Its last update came in November 2018, and it describes roughly 103 endpoints, only part of the full API.

The second file describes the legacy Zoom API v1. It uses the same Swagger 2.0 JSON format, carries the same deprecated status, sits in the github.com/zoom/api-v1 repository, and describes about 93 endpoints.

Both counts are small next to the whole platform, which the reference puts at 600+ endpoints. The official specifications reach eight areas: Meetings, Users, Accounts, Groups, Reports, Webinars, H.323 Devices and IM Groups. A client generated from these files therefore starts from what the plugin calls a "small subset" of Zoom's endpoints.